**Writing a lint rule for our `SKILL.md` files. What length limits should it check for a self-hosted Claude Managed Agents server?**

With default settings, check for 64 characters in `name` and 1024 characters in `description`. Both numbers are server settings, so confirm what your deployment uses. The `name` limit comes from `skills.max_name_chars` (`CMA_SKILLS__MAX_NAME_CHARS`), which defaults to `64` and can't go above `255`. The `description` limit comes from `skills.max_description_chars` (`CMA_SKILLS__MAX_DESCRIPTION_CHARS`), which defaults to `1024`. A rule that reads those two values from your settings will stay correct if an operator changes them.